Imagine two organizations that are linked together in Anthropic's Verification Portal, one with six linked AWS accounts for Claude and the other with four. Together they have used the default allowance of 10 for AWS, because organizations linked in this way share it. The allowance is counted on each cloud, so Google Cloud projects and Azure subscriptions have 10 each by default. An attempt to link an eleventh AWS account brings up the message "Account limit reached".